An app can hold a stored refresh token for a Claude user without knowing that the link behind it is gone, because Anthropic doesn't tell apps when such a link ends. In the Sign in with Claude beta, the link is called a sign-in connection, and its refresh token stops working at once when it ends. The app finds out on its next attempt to refresh, and the error it must be ready to catch is `invalid_grant`.